A platform engineer building a product for many customers is curious how another company keeps customers apart without slowing down its rollouts. Panther, a security monitoring platform for the cloud that uses Claude in Amazon Bedrock, gives every instance its own account. CEO William Lowe explained the arrangement in Anthropic's Panther case study. "Accessing the service through account-level integration really speeds things up," he said. "Each new Panther instance deploys in its own AWS account, providing true isolation while maintaining consistent security controls." In Lowe's account, the separate AWS account supplies the isolation, the security controls stay the same across instances, and account-level access supplies the speed. The case study adds that this architecture enables rapid scaling and seamless updates.